**Q: Plugins API versions and Security posture attestations: fully under our Claude Enterprise key or not?**

They differ. With customer-managed encryption keys (CMEK) on Claude Enterprise, these parts of each plugin version in the Plugins API are encrypted with your key:

- Display name and description
- Version number and release notes
- Files
- The list of components, such as the plugin's skills and commands

Security posture attestations are only partly covered. Your key encrypts the comments on an attestation, and the rest of each attestation is not encrypted with it.